**How file edits in a JetBrains IDE can sidestep Claude Code's Bash prompts**

Some JetBrains IDE configuration files can be executed automatically by the IDE. If Claude Code is able to change such a file without asking, the permission prompts it has for Bash execution may be bypassed. This exposure may arise when Claude Code runs in a JetBrains IDE with most working-directory edits approved unprompted (protected paths are the exception). The permission mode in question is `acceptEdits`, and running it inside a JetBrains IDE may carry increased risk.